Some prompts sent to Claude on Google Cloud's Agent Platform, together with their responses, can be kept as encrypted copies in Cloud Storage buckets that sit in the customer's Google Cloud project. Only covered prompts and responses are stored this way, and the arrangement must never be used for traffic containing protected health information (PHI), whether or not a Business Associate Agreement (BAA) exists with the cloud provider. The beta feature behind this is called Enterprise Frontier Safeguards, or EFS.